A recipe-planning web app has called Claude from C# for a long time through a NuGet package named `Anthropic`, pinned at a 3.X version. During routine upkeep a developer sees that the same package name now offers versions numbered 10 and up, and he is unsure whether this is simply a newer release of the client his app was built on.

The package name has changed hands. Versions 3.X and below of `Anthropic` were the community-built tryAGI SDK. As of version 10+, `Anthropic` is the official Anthropic SDK for C#. The community client has moved to a package called `tryAGI.Anthropic`.

If the recipe app needs to continue using the former client, he updates the project's package reference from `Anthropic` to `tryAGI.Anthropic`. If he wants the official SDK for the Claude API, he uses `Anthropic` at version 10 or later.